`storage_verification_failed` is an error code of the Claude API's beta External Storage endpoints, under `/v1/organizations/external_storage`. External Storage is a bucket in the organization's own cloud account that has been registered with Anthropic. The code comes with HTTP status 400 and means that the External Storage failed verification, so the request changed nothing. Its details have the type `BetaStorageVerificationFailedErrorDetails`, and the `failed_checks` array in those details lists what to fix, with one entry for each check that failed.